**Q: I've built LLM-as-judge setups before. What response shape does the Claude on Vertex AI course have its judge return?**

The example model grader in Claude Academy's course on Claude with Google Cloud's Vertex AI asks for a structured JSON object with four fields. A model grader is an AI model that assesses another output's quality during prompt evaluation. This is the format portion of its grading prompt:

```text
Provide your evaluation as a structured JSON object with:
- "strengths": An array of 1-3 key strengths
- "weaknesses": An array of 1-3 key areas for improvement
- "reasoning": A concise explanation of your assessment
- "score": A number between 1-10
```

Two fields are arrays of one to three items, one is a short explanation, and one is the number. The three non-score fields are there to keep the grader from defaulting to middling scores like 6.